**Which social networks can I post to from Claude with the JuzPost plugin?**

JuzPost - Social Media Scheduler, a plugin listed in the Claude marketplace, covers eleven destinations: YouTube, Instagram, Facebook, TikTok, X, LinkedIn, Pinterest, Bluesky, Threads, Tumblr and WordPress. According to its listing, you can both schedule and publish posts to them from Claude. The plugin works through a connector named Juzpost, which connects to www.juzpost.com. It also brings two skills, setup and social-media-scheduler, and two commands, `/post` and `/queue`. The social-media-scheduler skill names the same eleven destinations for drafting, scheduling and publishing.